Before recommending a tool to his colleagues, a high school history teacher wants to know how it makes its videos. He plans to turn key dates and short captions into an animated review clip, and he is asking whether the picture is produced by an AI model that invents imagery.

For the Video Generator plugin from MegaScenes, the Claude marketplace listing answers this directly. MegaScenes states: "Cards rendered locally without a generative media model." A generative media model is one that creates images or video, and by MegaScenes' account none is used to render the cards. What MegaScenes says the plugin produces is an MP4 built from ordered text cards, with animated titles, accent shapes and transitions. The teacher can pass this on as the developer's own claim about how the rendering is done.